**Can I set `maxTokens(300000L)` on a Claude Sonnet 5.6 batch request?** *I heard Message Batches allow 300,000 output tokens, so I assumed I only had to raise the number in my Java code.*

Raising the number isn't enough, and Claude Sonnet 5.6 isn't eligible. In the Message Batches API, which processes Messages API requests asynchronously, the 300,000 `max_tokens` cap comes from a beta named `output-300k-2026-03-24`. The Claude Java SDK turns it on with this call on the outer `BatchCreateParams` builder:

```java
.addBeta("output-300k-2026-03-24")
```

The batch then goes through `client.beta().messages().batches()`. The higher cap applies only on supported models, and neither Claude Sonnet 5.6 nor Claude Opus 5.6 is one of them. To get the 300,000 cap you need both the beta and a model that supports it.